**Shares are read-only in the Plugins API**

Shares control access to a member-owned Claude Enterprise plugin, meaning one in a member's personal marketplace. The owner creates them in claude.ai, aimed at every member, a group, or named members. Through the Plugins API you can list them but not alter them. A listed share is not proof of access: if the organization has turned off that kind of sharing in its claude.ai settings, the share stays in the list yet grants nothing while the setting is off, and the list gives no sign of this.